**My Zoom OAuth app has an ID and a secret. I assume the ID can be visible but the secret has to stay on my backend. Correct?**

Correct. According to the Marketplace reference in the Zoom plugin, a partner-built Claude plugin in Anthropic's knowledge-work-plugins repository, a Zoom OAuth app has two credentials. The **Client ID** is a public identifier. The **Client Secret** carries the instruction "Keep secret, server-side only," so it belongs on your server and should stay out of client-side code. Both values fall under **App Credentials**, one of the app configuration sections in the Zoom App Marketplace, the portal at marketplace.zoom.us where Zoom apps are created, configured and published.